**A forgotten code path that still bills without a customer token**

Imagine one job in your back end that was never migrated to customer access tokens. It authenticates as the operator service account alone and sends `bill_to: "user_profile"` for a Linked billing customer. After you turn on `disable_operator_only_auth` (Claude Platform OAuth, beta), that job's requests are refused, while the customer continues to show as **Linked**. Your logs are therefore the place to catch it, and the error to look for is `403 user_profile_not_billable`.